**Q: Does Anthropic publish anything that helps a legal team check open source licenses?**

Yes. Anthropic's GitHub repository anthropics/claude-for-legal includes the `ip-legal` plugin, also called the IP Counsel plugin, and one of its skills is `oss-review`. That skill runs an open source license compliance check on a dependency list, a single library, or outbound code. It is intended for three situations. The first is reviewing a manifest, an SBOM (software bill of materials) or a repo for copyleft obligations and license compatibility. The second is answering whether a particular library can ship. The third is preparing the team's own code to be open-sourced. As with every output of the plugin, the result is a draft for attorney review, not a legal conclusion.